A solo developer maintains a Python service that uses Claude to tag community-forum posts by topic. She keeps postponing quality testing because she assumes it means installing a heavyweight toolkit, moving folders around, and converting her sample posts to someone else's file layout.

None of that is required. An eval for a Claude-powered application consists of input examples, a way to run the app against each input, and a way to grade each output. It needs no particular framework, no restructured repository, and no special input schema. The eval is fitted to the codebase, and the codebase stays as it is.

The runner is usually a plain Python script, though a CLI, a pytest suite, or whatever suits the stack also works. Because her project already uses pytest, she can keep the sample posts in their current format and write the eval as a pytest suite beside her existing tests.